# How to brief members on the limits of sensitivity label blocking in the Claude Office add-ins

Use these steps after an Owner or Primary Owner has chosen Microsoft Purview sensitivity labels to block for Claude for Excel, PowerPoint, Word, and Outlook. The feature is available on Enterprise plans and applies to members signed in with an account in your Claude organization. While a document or email has a blocked label, Claude does not read it.

1. **State the purpose.** Tell members that blocking helps prevent accidental use of labeled content. Someone who sets out to work around it is not stopped by it.
2. **Explain pasting and typing.** Anything a member pastes or types is outside label blocking, including text copied from a blocked file.
3. **List the file types with no check.** Images, text files, archives, attached emails, and cloud links have no label check of their own. Checks do run on current Office formats and on PDF files.
4. **Separate the two cases for older Office files.** In Excel, PowerPoint, and Word, Office 97-2003 files cannot be attached while your organization blocks at least one label. Outlook differs: when an email is not blocked, its older `.doc`, `.xls`, and `.ppt` attachments are not checked for a blocked label.
5. **Mention the calendar.** Claude for Outlook checks the labels on received email and drafts, and it leaves meetings and events unchecked.

These steps describe blocking configured in Claude Organization settings. If you manage the add-ins from the Enterprise Admin Console, set document access policies on its Office Agents page instead.